**Q: Our main repo gets a flood of pull requests and I don't want Claude reviewing all of them. Do we have to leave that repo out entirely?**

No, you can enable it and choose the "Manual" trigger. With Manual, Code Review for Claude Code starts a review only when someone comments this on a PR:

```
@claude review
```

That makes it a good fit for high-traffic repositories where you want to select which PRs get reviewed. The trigger is set per repository, so your other repos can use a different one. Code Review is available on Team and Enterprise plans, except for organizations with zero data retention enabled.